If an admin adding a Claude Tag connector can't click the button for sending the credential form to a teammate, there are two possible causes: the credential type is something other than Bearer or Basic, or the credential has path prefixes. Either one makes **Copy setup link for another admin** unavailable, because a setup link supports only those two types and has no way to carry prefixes. Path limits are still possible for a credential that arrives through a link. The order is reversed: the teammate submits it, the admin approves it, and the path restriction is applied afterward.